`BetaConfirmContext` is the argument handed to a `confirm` approval callable in the browser toolset, which is in beta in Anthropic's Python and TypeScript SDKs. Its `member` names the action being called, `input` holds the call's input (with a `.to_dict()` method in Python), and `tab_url` (TypeScript: `tabURL`) gives the page's URL. The URL can be `None` in Python or `undefined` in TypeScript.

```python
from anthropic.tools.browser import BetaConfirmContext
```

```typescript
import type { BetaConfirmContext } from "@anthropic-ai/sdk/helpers/beta/toolsets";
```